A computational biologist sees another model announcement with impressive public scores. She has no idea whether those numbers predict anything about her own analysis tasks, and her informal test of asking a few random questions changes every time.

AI Fluency for Scientists (beta) on Claude Academy recommends building a personal benchmark for this situation. The reasoning is that new models come out often and their public scores say little about your own work. The section "Set benchmarks for the progress that matters to you" gives a repeatable way to measure whether AI is getting better at the tasks you care about, and to decide in advance what you will do when it is. With the five-task benchmark built in the course, she can tell in minutes whether a new model is better at her work.